**Worked example: a DCF model that passes on its second evaluation**

A developer uses Claude Managed Agents (beta) to build a financial model and defines an outcome, meaning a target result that a grader checks against a rubric. The run begins with this event:

```json
{
  "type": "user.define_outcome",
  "description": "Build a DCF model for Costco in .xlsx",
  "rubric": { "type": "file", "file_id": "file_01..." },
  "max_iterations": 5
}
```

The session echoes it, adding `processed_at` and an `outcome_id`, here `outc_01a...`.

The grader opens its first pass with `span.outcome_evaluation_start`, which holds `id`, `outcome_id`, `processed_at` and an `iteration` of `0`. Suppose the matching `span.outcome_evaluation_end` reports `needs_revision`. The agent starts a new cycle, and the next start event shows `iteration` as `1`, the re-evaluation after the first revision. Numbering begins at zero, so `1` is the second evaluation.

This time the end event has `result` set to `satisfied`, which sends the session to `idle`. Of the five possible values, `max_iterations_reached`, `failed` and `interrupted` never occurred in this run. Alongside `result`, the event gives an `explanation`, the `outcome_evaluation_start_id` of its start event, `outcome_id`, `iteration`, `processed_at`, and a `usage` object with `input_tokens`, `output_tokens`, `cache_creation_input_tokens` and `cache_read_input_tokens`. The same event type would also have been emitted had the session been interrupted mid-outcome.

The spreadsheet was written to `/mnt/session/outputs/` inside the sandbox. In Python, the developer lists the session's files through the Files API and downloads one by ID:

```python
files = client.beta.files.list(scope_id=session.id, betas=["managed-agents-2026-04-01"])
for file in files:
    print(file.id, file.filename)

if files.data:
    client.files.download(files.data[0].id).write_to_file("/tmp/output.txt")
```